**Which files block the AGENTS.md fallback in Claude Code**

A person's `~/.claude/CLAUDE.md` does not stop Claude Code from falling back to a project's `AGENTS.md`. Neither does an organization's managed file, a `.claude/rules` file or the `CLAUDE.md` of an added directory. What does stop it is any `CLAUDE.local.md`, `.claude/CLAUDE.md` or `CLAUDE.md` between the root and the working directory: a single one hands the entire project to the engine. This rule governs `claude-md-or-agents-md`, the default mode of the built-in agents-md plugin.